**When I build a code map from the Playground plugin's template, do the layers go in vertical columns from left to right?**

No, they run as horizontal bands. The code map template of the playground skill, in Anthropic's claude-plugins-official repository, groups nodes by Y-position, so every component of one layer sits within the same range of y coordinates. Its example puts the Client layer at y 30-80 and the Server layer at y 130-180, and it asks for consistent spacing. Filtering works on two separate properties: nodes are shown or hidden according to their layer, while connections are shown or hidden according to their type. Unchecking the Server layer therefore hides the nodes assigned to that layer.